**Q: I've shipped a few Zoom embeds, and my understanding is that I can't assume every meeting has the same AI Companion features, because it comes down to settings. Is that correct?**

Yes. The Zoom plugin's meeting-sdk reference, in anthropics/knowledge-work-plugins, describes AI Companion in the Zoom Meeting SDK as "Settings-dependent": the features depend on account and meeting settings. AI Companion's features in that reference are Query (asking questions during a meeting), Smart Summary (an auto-generated meeting summary) and Smart Recording (highlighting key moments in a recording). Because SDK access is read-only, your code can't override those settings, but it can ask what is available. On Android, `aiController` being the `InMeetingAICompanionController`:

```java
List<AICompanionFeature> features = aiController.getAvailableFeatures();
```

The Android listener callback `onAICompanionFeaturesChanged()` is where the reference re-checks that list.